For development work in Claude Managed Agents (beta `managed-agents-2026-04-01`), a cloud environment can keep networking limited while allowing package managers and MCP servers. One cURL request sets that up. The body holds a `name` and a `config`, and the destination is `POST https://api.anthropic.com/v1/environments`:

```bash
curl -X POST https://api.anthropic.com/v1/environments \
  -H "Content-Type: application/json" \
  -H "x-api-key: $ANTHROPIC_API_KEY" \
  -H "anthropic-version: 2026-10-21" \
  -H "anthropic-beta: managed-agents-2026-04-01" \
  -d '{"name": "my-dev-env", "config": {"type": "cloud", "networking": {"type": "limited", "allow_package_managers": true, "allow_mcp_servers": true}}}'
```

The two permissions are the booleans `allow_package_managers` and `allow_mcp_servers`.